**Q: I saw something called the USAFacts Government Data Connector in the Claude marketplace. What does it actually do?**

The USAFacts Government Data Connector links Claude to government data that USAFacts organizes and maintains. Its listing in the Claude marketplace sums up the purpose in one line: "Give Claude a better source for government data." Once it is added, you can ask Claude questions about the state of the nation, such as how unemployment looks or where federal money goes, and get answers centered in real data from federal sources. USAFacts is the organization that curates the data, and Claude is where you ask the questions and read the answers.